Whenever Yuki, a DevOps engineer, adjusts which commands Claude Code may run, she quits and relaunches it to be safe, interrupting long pieces of work.

Those restarts are usually unnecessary. Claude Code watches its settings files and reloads them when they change, and the reload covers user, project, local, and managed settings. Most edits apply to the running session, including edits to `permissions`, `hooks`, and credential helpers such as `apiKeyHelper`. Yuki can save the file and keep working.

There are exceptions. Managed settings that her organization delivers through MDM (device management) or from the claude.ai console reach a running session on a schedule rather than on save. Claude Code also reads some keys only once at session start, such as `model`, `effortLevel`, and `modelSettings`, so editing those in a file doesn't reach the session that is already open.